**Q: Our team lead says a checkmark next to a Claude connector means Anthropic did a security audit on it. Is that right?**

That overstates it. The checkmark marks a Verified connector, which means Anthropic tested the connector's tools for quality and compatibility and found that it met the Software Directory Policy requirements at the time of review. This is a closer look than a Community connector gets.

Verification is not a security audit, and it doesn't guarantee how the connector will perform. The developer still operates the connector and controls its tools, and those tools can change after Anthropic's review is finished. So the checkmark describes the connector as it was when reviewed.